**Does a pending review pause the whole agent?**

A reviewer who leaves a tool call undecided might expect the agent to stand still until the decision is sent. That expectation fails when a Claude Managed Agents (beta) session lets the agent work during open tool calls. Only the waiting call is held, and the agent's remaining work can proceed. The same is true of any call that waits on the client, not just one pending approval. This is the behavior of sessions created with `async_tools` enabled.